**I'm looking through Anthropic's customer stories. Is Benchling listed as a large enterprise customer?**

No. Anthropic's case study gives the company size for Benchling, the biotech R&D platform, as Small. The location is North America, and the industry is life sciences, with an additional tag of Beneficial Deployments. The product named is the Claude Platform and the partner is AWS, which matches how Benchling reaches the models: it uses Claude in Amazon Bedrock.